**I've been telling my team that a Claude Tag block entry works the same wherever Claude's sandbox runs, including one we host ourselves. Am I right?**

That claim goes too far. Domain entries, the allow and block rules in a Claude Tag Bundle, need Agent Proxy, which is Claude Tag's network layer. When a request from Claude passes through Agent Proxy, a matching allow entry lets it through and a matching block entry refuses it. The environment is the sandbox that Claude works in, and a self-hosted environment might bypass Agent Proxy. Traffic that bypasses it isn't controlled by your entries. You can manage entries with the Claude Tag API (beta, Claude Enterprise organizations only), but an entry's presence in a Bundle doesn't show that it governs a self-hosted environment's traffic.